**Chart types in Claude Sheets**

Claude Sheets, the spreadsheet built into Claude, offers bar, line, and pie charts, plus a wide range of other chart types that Claude can generate. To add a chart yourself, select cells with numbers, choose "Insert chart" in the toolbar, and pick a chart type. Right-clicking the selection and choosing "Make chart" also works. The product is in beta on Pro, Max, Ultra, Team, and Enterprise plans, and on Enterprise it stays off until it's turned on in Organization settings > Artifacts.